**Test plan: resilience of a Claude Managed Agents event loop with async tools**

Scope: a TypeScript or Python client for a Claude Managed Agents session created with async tools enabled (`async_tools` set to `{"type": "enabled"}`). The tool under test, `ship_parcel`, is a custom tool that the client runs and that is not safe to repeat.

| # | Simulate | Expected behavior |
|---|---|---|
| 1 | Two idle events list the same call | One shipment. The same call can appear in several idle events, even after the client started it. |
| 2 | The process restarts after the call started | The new process finds the call's event ID in storage and doesn't ship again. |
| 3 | The process restarts after shipping, before the result was sent | The saved result is still in storage, and no second shipment is made. |
| 4 | The stream ends with no error in mid-turn | The client reconnects and reads the history for missed events. |
| 5 | The connection drops | Same as test 4. |
| 6 | An idle at `requires_action` | The loop keeps reading. |
| 7 | Any other idle | The loop stops. |

Tests 2 and 3 check write order. The event ID is recorded before the call starts and the result is recorded before it is sent, both in storage that outlives the client. A client built from the "Reference: Custom Tool Loop" sample in the Python and TypeScript READMEs works with async tools but keeps no such record. Add one unless the tools are safe to repeat.

Test 4 reflects real behavior: the server can close a stream after several minutes without events, as during one long call.

Tests 6 and 7 cover the idle-break gate, the rule for leaving the loop on an idle, which async tools leave unchanged.